**`stop_reason` of `max_tokens` with adaptive thinking**

A `stop_reason` of `max_tokens` in a Messages API response shows that output ended at the request's `max_tokens` limit. With adaptive thinking that limit must leave room for the thinking as well as the answer. Two remedies exist: raise `max_tokens`, or lower the effort level in `output_config.effort`, the setting that controls thinking depth. Checking for this stop reason is part of testing a migration from extended thinking before traffic moves.